A bench chemist records her reactions in an electronic lab notebook. She also uses Claude every day, and she wonders whether she could type a plain question about her notebook instead of clicking through it.

If her notebook is Signals, the Claude marketplace has a listing for this: Revvity Signals AI. Its tagline is "Natural language access to Signals electronic notebook". Natural language here means ordinary written questions and requests.

The listing explains how the access is provided. It connects Claude.AI assistants to the Revvity Signals scientific intelligence platform, so the assistant on one side is linked with the Signals platform on the other. To get started, the chemist opens the Revvity Signals AI page in the Claude marketplace and uses its "Add to Claude" link, which opens in a new tab.